**`PreToolUse` hook output in Claude Code**

`PreToolUse` is a Claude Code hook event that fires on tool calls inside the agentic loop, before the tool runs (`EndConversation` calls skip it). A hook, meaning a user-defined handler that Claude Code executes automatically, reports its decision for this event inside the `hookSpecificOutput` object. From there it can allow the call, deny it, or escalate it to the user. The same object also lets the hook change the tool's input ahead of execution with `updatedInput`, or hand Claude extra information with `additionalContext`.